Players in a tabletop gaming chat server summon a bot that narrates dice rolls through `AsyncAnthropic`. After the upgrade to `anthropic` 1.x, the variable that should hold Claude's message holds a coroutine, although the request line itself is still awaited.

Awaiting the request no longer covers the body. In the `anthropic` Python SDK 1.x, `.with_raw_response` on an async client returns `AsyncAPIResponse`, whose `parse()`, `json()`, `text()` and `read()` methods are coroutines. The three 0.x expressions translate one for one:

| 0.x | 1.x async |
|---|---|
| `r.parse()` | `await r.parse()` |
| `r.text` | `await r.text()` |
| `r.content` | `await r.read()` |

```python
r = await client.messages.with_raw_response.create(...)
message = await r.parse()
```

Each body read takes a single `await`, and attributes such as `r.headers` take none.